**A fixed `_meta.ui.domain` and cross-conversation supersession**

A fixed `_meta.ui.domain` on an MCP App's resource can cause the widget's iframe origin to be shared across Claude conversations and tabs for that connector. `BroadcastChannel` reaches everything on the same origin, so where the origin is shared, a constant channel name such as `"my-app-cart-supersede"` spans those conversations. The supersession election, which disables older widget copies in favor of the newest, can then let a widget in one conversation supersede a widget in a different one.